IAM actions for Safety Cases are one of two permission sets that a caller needs on Claude Platform on AWS before it can use the beta Safety Cases API. The other set is the pair of AWS STS actions required of every caller. Both must be allowed for the IAM principal that makes the request, and the Compliance API must be on. The Safety Case actions apply to every workspace, so grant them to few principals.